Claude can reorder stock and update shelf counts for a hardware wholesaler through tools. The developer's approval service already rules on prompts, and he is sketching a second reply format that would approve some actions in a batch and refuse others.

Inference hooks, available only to Claude Enterprise organizations, has a single verdict body. Tool call frames, which ask the AI security server about tool calls, and file frames, which ask about uploads, take the same JSON as prompts. On a tool call frame, `allow` lets the calls run and the response continues. `deny` stops all of the calls and ends the response with the same error as a denied prompt, `deny_reason` included:

```json
{
  "action": "deny",
  "deny_reason": "Reorders are paused during the stock count."
}
```

Text that was delivered before the first tool call is not taken back.